**Can I change our Claude Code managed settings mode and the group ordering together, without one change landing before the other?**

You can. In the Claude API's beta Organization endpoints, the organization's Claude Code managed settings configuration holds two things, the mode and the RBAC Group order, and both live at one path:

```
GET  /v1/organizations/claude_code/managed_settings/configuration
POST /v1/organizations/claude_code/managed_settings/configuration
```

The `GET` retrieves the current mode and the RBAC Group order. The `POST` changes the mode, the RBAC Group order, or both, and it does so in one atomic write. Sending both changes in a single request applies them together.